**Expected a citations list on the response object**

*I turned citations on and went looking for them at the top level of the response. My assumption was one list for the whole answer, empty when nothing is cited.*

Both parts need adjusting. In the Claude API C# SDK you read citations from each text block, through `TextBlock.Citations`, and every entry is a `TextCitation` union (a wrapper around one of several citation types). For a block that cites nothing, the property is null, so iterate it as `text.Citations ?? []`:

```csharp
foreach (var block in response.Content)
{
    if (!block.TryPickText(out var text)) continue;

    foreach (var citation in text.Citations ?? [])
    {
        switch (citation.Value)
        {
            case CitationCharLocation c:
                Console.WriteLine(c.CitedText);
                break;
        }
    }
}
```

That `case` covers plain text documents.